# Disable or delete: choosing how to stop a Claude Developer API key

Any Developer API key that you think has leaked should be stopped. The API keys page in the Claude Console (`platform.claude.com/keys/api-keys`) offers two actions for this, and they differ in whether you can go back.

**Choose Disable when you may want the key again.** A team that sees a suspicious log line but hasn't confirmed an exposure can disable the key while it investigates. **Re-enable** restores the key afterward. One condition blocks that: while the **Allow creating new API keys** setting is off, a disabled key can't be re-enabled. An organization admin controls the setting on the Console's Security page, and it applies to the whole organization.

**Choose Delete when the key should never work again.** Deletion can't be undone.

The Admin API, which manages an organization, shows the outcome in each key's `status`:

| Action | `status` afterward |
| --- | --- |
| Disable | `"inactive"` |
| Re-enable | `"active"` |
| Delete | `"archived"` |

Deleting does not remove the record from List API Keys. The key continues to appear there, marked `status: "archived"`.

Both actions come after someone suspects a leak. Two other controls work in advance. An expiration, which is chosen when the key is created and can't be changed afterward, bounds the time that a leaked key stays usable. IP allowlisting, which is in beta, restricts the places where a leaked key works. When you create a replacement for a stopped key, that is the moment to set its expiration.